Dana wants to flip her animated background between blue and orange by clicking it, but rapid clicks and clicks on chat messages do nothing. Her background comes from a Claude Code mod, a plugin with JavaScript hooks, drawn with the `Shader` element in the Desktop app's Code tab (Claude Code v2.1.326 or later). Clicks reach the mod as the `ui.pointer` event under two conditions: the mod has set the theme, and the user clicks a part of the backdrop that the app doesn't cover, such as empty space beside the conversation. The app sends at most two clicks a second and drops the rest. A typical handler changes state and asks for a redraw:

```javascript
on('ui.pointer', async ($, e, next) => {
  warm = 1 - warm
  $.ui.invalidate('ui.render')
  return next(e)
})
```

`warm` is the number her shader uses to choose the color.